The ai-inventory skill in Anthropic's ai-governance-legal plugin (claude-for-legal repository) keeps its EU AI Act inventory in this YAML file:

```
~/.claude/plugins/config/claude-for-legal/ai-governance-legal/ai-systems.yaml
```

When the file does not yet exist, the skill has Claude create it with an empty `systems:` list at the time the first `add` runs. Each new AI system receives an ID of the form `sys-NNN`, in which NNN is the next integer in the file.